Reading the model name once, at the top of a stream, gives a stale result if another model takes over later. That can happen on the Claude API under server-side fallback (beta header `server-side-fallback-2026-07-01`), which retries a refused request on a different model during the same call. The remedy is to overwrite the name at every handover: begin with the model in `message_start`, then substitute `to.model` from each `fallback` block. With the Python SDK, over a streamed response named `stream`:

```python
model = None
for event in stream:
    if event.type == "message_start":
        model = event.message.model
    elif event.type == "content_block_start":
        if event.content_block.type == "fallback":
            model = event.content_block.to.model
```